Someone generating synthetic test cases with Claude may already have sample variable values or may have none, and the Claude Cookbook's Python notebook covers both situations with separate wordings of its request. One wording includes an `<examples>` block holding the user's sample test cases, and the other omits that block. Whether any examples were passed in settles the choice, which is made inside `format_prompt_template_for_synth_evals`.

```python
template = "Describe the {{topic}} of a {{animal}}."

# Uses the version without examples
format_prompt_template_for_synth_evals(template, [])

# Uses the version with an <examples> block
format_prompt_template_for_synth_evals(
    template, [{"animal": "cat", "topic": "movement patterns"}]
)
```